**Which of our repos gets the most Claude Code Review activity? The org totals don't help me.**

Use the **Repository breakdown** section at claude.ai/analytics/code-review, the analytics dashboard for Claude Code's Code Review feature. For each repository it lists the number of PRs reviewed, comments resolved, and review runs, along with an estimated cost. It also offers a per-PR view.

Two limits apply to the costs in that section. They are estimates at list price, before any discounts or credits, and they cover only reviews that Claude posted on a pull request. They work for comparing repositories or for estimating monthly spend from a pilot, but your Anthropic bill is the place to find invoice-accurate spend.